The fsi-strip-profile skill is part of the investment-banking plugin in Anthropic's GitHub repository anthropics/financial-services. It creates investment banking strip profiles, which are company profiles, for use in pitch books, deal materials and client presentations. Its output runs from 1 to 4 information-dense slides, built with quadrant layouts, charts and tables. The skill's file is `plugins/vertical-plugins/investment-banking/skills/strip-profile/SKILL.md`.